**Which Canva plugin skill fits the task? A decision guide**

The Canva plugin for Claude handles several kinds of Canva design work, and the need at hand points to the skill.

**The same design has to appear on several social networks.** The resize skill prepares it for Facebook, Instagram and LinkedIn in a single step. By the listing's account, it processes all major social platforms in parallel with exact pixel specifications.

**A spreadsheet holds the data for many designs.** Bulk-create generates designs from spreadsheet data using brand templates. Check the Canva plan first, because this skill is the one that requires Canva Enterprise.

**The question is whether a design follows the brand kit.** Brand-check runs a compliance audit on five dimensions, namely color palette, typography, logo treatment, copy tone and overall consistency. Its flags read on-brand, off-brand or unverifiable.

**The question is about the design's visual hierarchy or accessibility.** Those two topics belong to the design-feedback skill, which returns structured feedback on them.

**Suggestions are already sitting in comments on the design.** The plugin can be asked to read the design's comment threads and apply the suggested changes automatically.

Brand-check and design feedback are both ways of reviewing a design, but they ask different things. Brand-check measures a design against the brand kit, including its colors, fonts and logo usage, while design feedback looks at hierarchy and accessibility.